Anthropic's two prompt engineering tutorials give interactive learners another way in. The GitHub prompting tutorial is filled with examples and teaches prompt engineering fundamentals. The Google Sheets prompting tutorial is a lighter-weight version of it, delivered as an interactive spreadsheet. Either can be the starting point instead of the reference material. One caution applies: the GitHub tutorial was written for Claude 3 models, so "Prompting best practices" takes precedence where the two differ.